Changing only the model name during a migration from Claude Sonnet 4.6 to Claude Sonnet 5.6 also shifts a setting that the code may never mention. On the Claude API the value goes from `high` to `medium`. A move to Claude Opus 5.6 or Claude Haiku 5.5 would land on `medium` as well, whereas Claude Fable 5.2 would stay at `high`. The setting in question, which steers how much the model thinks under adaptive thinking, is the default of the effort parameter.